**Telling which data set an organization export contained**

A reader of Anthropic's Compliance API activity feed can distinguish a `"conversations"` export from a `"workbench"` export; the remaining possibilities are `"unspecified"` and null. These values belong to the optional `export_type` field, carried by the `org_data_export_started`, `org_data_export_completed` and `org_data_export_accessed` activities from `GET /v1/compliance/activities`. The completed activity uses it for the exported data set and the accessed activity for the downloaded one. Older completed and accessed records, written before the field existed, omit it entirely.

```json
{ "type": "org_data_export_accessed", "export_type": "workbench" }
```